Streaming thinking summaries is a Messages API pattern in which an application displays a summary of Claude's reasoning as it arrives and then displays the answer. A summary is the readable text placed in each thinking block when `display` is `"summarized"`:

```json
{"thinking": {"type": "adaptive", "display": "summarized"}}
```

Timing depends on the model. On Claude Opus 5.6 and Claude Sonnet 5.6, the summary arrives after the reasoning ends.